**Lenient for the planted bug, strict for the real runs**

Testing whether your code invalidates thinking blocks on `claude-opus-5-6` needs two behaviors from the Claude API. While you plant a change in a session that makes Claude think, you want a full list of invalid blocks, which `"drop_block"` provides:

```json
{
  "thinking": {
    "type": "adaptive",
    "block_binding": {
      "prefix_mismatch_behavior": "drop_block"
    }
  }
}
```

Once the planted change is gone and real sessions are running, you want a 400 error that fails the build, which `"error"` provides when every request sets it. Drive both stages through your own code with the beta header `thinking-binding-controls-2026-08-01`. The parameter you switch is `prefix_mismatch_behavior`.